Writing his first block for a Slack workspace where Claude runs, a junior DevOps engineer asks a colleague which arguments he cannot skip.

In the Anthropic Terraform provider, the `anthropic_beta_claude_tag_slack_workspace` resource requires exactly two. The first is `id`, a String holding the workspace's identifier, which starts with `slws_`. The second is `settings`, an Attributes block holding the workspace's own settings.

```terraform
resource "anthropic_beta_claude_tag_slack_workspace" "example_beta_claude_tag_slack_workspace" {
  id = "slws_01Hq8TzW5mKc2YbX7vNd4RfJ"
  settings = {
    enabled = true
  }
}
```

His colleague adds a caution about `settings`. Leaving a setting out does not leave it alone. Terraform clears it, and the workspace then inherits that setting. In the block above, only `enabled` is kept as the workspace's own value. The first apply clears omitted settings too, and a cleared setting cannot be restored.